Deleting a transcript is up to you when you use Claude Managed Agents (beta). It remains stored until you take that step, since the session it belongs to is a stateful resource. Apart from self-hosted Managed Agents under Legacy ZDR, the product is not eligible for zero data retention, which is abbreviated ZDR.